"Modernizing Legacy Code with Claude Code" is an Anthropic webinar available on demand. Anthropic's Applied AI and Claude Code teams present it, and it is built around live demos in which Claude Code modernizes real codebases. The featured speakers are Belinda Neal, Managing Director for Financial Services at Anthropic; Harsh Patel, from Applied AI at Anthropic; and Morgan Lunt, from the Claude Code team at Anthropic.